A cryptography researcher loses his connection while four parallel helpers are working on four sub-questions. Three had finished. He does not want to pay for those three again.

The `/math-proof:siege` skill in the math-proof plugin for Claude Code handles this on resume. A wave is one round's batch of queries, each given to its own worker sub-agent. When `state.md` records a wave as the phase, the skill first runs the `answers` command of its bookkeeping script, `scripts/ledger.py`, on that wave's query stems. It launches workers only for queries the script does not report answered, so here one worker starts. That launch counts as the wave's first, so the wave's one re-run still follows. An answered query whose index line is missing gets this line:

```
{Q} | answered | (finished before this session resumed)
```